**Q: I came across something called Commit Commands in the Claude marketplace. What is it for?**

Commit Commands is a plugin listed in the Claude marketplace on claude.com. Its purpose is to streamline your git workflow by giving you commands for three everyday jobs: committing, pushing and creating pull requests. The plugin automates common git operations, so steps you would otherwise run one at a time are handled by a command. It also writes commit messages for you with AI, and according to its listing those generated messages match the style conventions that your repository already uses.